**Who actually answers at the helplines Claude points to, and when are they open?**

Trained personnel answer. The person could be a volunteer, a counselor, or someone who has been through similar situations. These crisis helplines are free services that provide support during tough times, and their responders are not Anthropic employees. You can usually reach a helpline in more than one way, often by phone, text, online chat, or some combination of those. Most operate around the clock, every day of the year. Since contact methods vary by helpline, check what is available and pick whichever feels most comfortable for you. The service itself is free, although your carrier's standard phone, texting, or data rates may apply.